**`tools.custom.name`**

`tools.custom.name` is the String that names a custom tool in the `anthropic_beta_agent` resource, the Anthropic Terraform provider's resource for a Managed Agents agent. The name must be unique. Its length must be 1-128 characters, and it is made of letters, digits, underscores and hyphens. A value such as `lookup_order-2` uses all four kinds of character.

```terraform
custom = {
  name = "lookup_order-2"
}
```